**Separate answers for each Python message**

A Python application that wants a distinct response to every message in a Claude Agent SDK session alternates between sending and reading. It opens the session with `async with ClaudeSDKClient() as client:`, sends a message with `await client.query(...)`, and reads the reply to its end before it sends anything else. The reading step is the loop `async for message in client.receive_response():`, and the end of that loop is the point at which the next `client.query()` call belongs.